**Q: What access does the Claude extension for Docs, Sheets, and Slides actually require from Google? Does it get my Gmail?**

Claude for Google Workspace (beta) needs two Google permissions:

- "Display and run third-party web content in prompts and sidebars inside Google applications" shows the sidebar.
- "View and manage documents, spreadsheets, or presentations that this application has been installed in" lets Claude read and edit the one file you opened it in. Google enforces that limit unless you or your admin grants the Sheets permission for native Google charts, which extends access to any spreadsheet you can open.

The extension does not request access to Gmail, Calendar, your contacts, other kinds of files in Drive, or the ability to make network requests from your file.